**What exactly is "Bedrock Mantle", and how is it different from plain Bedrock for Claude Desktop?**

Amazon Bedrock Mantle is the Anthropic-native API surface of Amazon Bedrock, and you can point Claude Desktop on 3P (the third-party inference deployment of Claude Desktop) at it to use Claude models. Two things separate it from the standard Amazon Bedrock provider. First, Mantle speaks the Anthropic Messages API directly. Second, it authenticates with a bearer token instead of the AWS SigV4 credential chain. The practical result is lighter device setup: your users' machines don't need the AWS CLI, a named profile, or any IAM Identity Center configuration to reach Claude through Mantle.